**`/fast` and the usage credits notice in Claude Code**

`/fast`, the Claude Code command for fast mode, is one of two places that show a notice added in version 2.1.345 (December 10, 2026). The notice is for subscribers and tells them that fast mode draws from usage credits. The other place it appears is at startup, when fast mode is on.